A wind farm's telemetry daemon is written in Go. To get plain-language summaries of turbine alarms from Claude, its maintainer launches a small script in another language as a subprocess and reads the output, which means shipping a second runtime to every site.

Anthropic publishes an official Go SDK for the Claude API at github.com/anthropics/anthropic-sdk-go, so the daemon can make the calls itself. The Go SDK was first released on December 17, 2024, in alpha.

Its status changed twice afterward. It moved from alpha to beta on March 31, 2025, and from beta to its first stable release on May 22, 2025. If the maintainer once looked at the repository around the end of 2024 and passed because of the alpha label, that label described the initial release only.